**Fewer prompts without handing decisions to a model**

Mei is tightening a data pipeline on her MacBook and keeps approving small shell commands in Claude Code. She wants fewer interruptions, but she would rather not have a classifier model review actions for her, which is how auto mode works.

The combination for her is Manual mode plus Claude Code's built-in Bash sandbox in auto-allow mode. The sandbox limits what a command can reach once it runs, and auto-allow cuts down the permission prompts. She starts the session in Manual mode:

```bash
claude --permission-mode default
```

Inside the session she runs `/sandbox` and selects auto-allow.

The built-in Bash sandbox is available on macOS, Linux and WSL2, so her machine qualifies. Some commands still prompt in this setup, and Mei should expect to answer those herself.